**Prompt review: requesting an updated exercise routine in Apple Notes**

The setting is the Claude desktop app on a Mac with the "Read and Write Apple Notes" desktop extension connected, which lets Claude write to Apple Notes. A user already has a knee routine from Claude and drafts this follow-up:

```text
Give me new exercises and put them in Notes.
```

**Comment 1: the situation is missing.** A request for a routine should say what the user is working on, list limitations or goals, and describe the format that would help them follow through. It can also name the note.

**Comment 2: the direction of change is unclear.** Claude can adapt a routine in several ways. It can raise the difficulty through harder variations, more resistance or extra exercises, swap exercises that aren't working, or scale back after a setback. The prompt should say which applies.

**Comment 3: no formatting is specified.** Apple Notes calls for a different structure than a normal file output. For easy mobile viewing, ask for HTML `<br>` tags between lines and sections, abbreviations, and an emphasis on quick-reference information.

**Revised prompt:**

```text
These exercises are getting easier. Progress this routine to the next
level: harder variations, more resistance, or additional exercises that
build on what I've mastered. Keep it appropriate for continuing knee rehab.

Save this to my Notes app as "Knee Strengthening Routine". Use HTML <br>
tags for line breaks, use abbreviations, and include quick reference
info only. Optimize for mobile, not desktop.
```

**Comment 4: one step happens outside the chat.** This is an injury-recovery routine, so the user should show it to a doctor or physical therapist before starting it.